`user_location` and domain lists are settings of Claude's web search tool that exist in both the Messages API and Managed Agents, in different places. A Messages API request puts them on the `web_search` tool in `tools`. A Managed Agents configuration puts them on the `web_search` entry of the agent toolset. The overlap is not complete: `max_uses` can be set on the Messages API tool, while Managed Agents does not make `max_uses`, `citations` or `cache_control` available for web search.